**Where's the toggle to switch off "Block requests that mint new credentials" on a Google Cloud identity we already connected in Claude Tag?**

You choose that setting when the identity is connected, so turning it off means reconnecting. It refuses requests such as ones that create keys, tokens, or other credentials.

1. Review the identity's IAM permissions first. The block is a safeguard on top of IAM and not a replacement for it.
2. In the **Cloud roles** table, click **Remove** in the identity's row.
3. Connect the identity again with the **Block requests that mint new credentials** checkbox cleared.

Federated connections are managed on the **Federated agent access** page, and changing them needs an organization Owner or an admin with full Claude Tag management permission.